**Q: All the Zoom Contact Center Reports V2 scopes have `dataset_` in the name, don't they?**

No, three of them don't. The granular OAuth scopes reference in the Zoom plugin for Claude, a partner-built plugin in Anthropic's knowledge-work-plugins repository, lists these Reports V2 (CX Analytics) endpoints with non-dataset scopes:

- List operation logs uses `contact_center:read:operation_logs:admin`.
- List historical Zoom Phone to Contact Center call journey data uses `contact_center:read:call_journey_log:admin`.
- List historical engagement log data uses `contact_center:read:engagement_log:admin`.

The last one is easy to confuse with List historical engagement dataset data, a different endpoint whose scope is `contact_center:read:dataset_engagement:admin`. The log endpoint takes `engagement_log`, and the dataset endpoint takes `dataset_engagement`.